**I made a Gateway deposit with the Circle CLI's old eco method, and the intent seems to have expired with my USDC still in it. Does Circle Skills cover getting it back?**

It does, provided your deposit matches the case that the recover-eco-funds skill describes. This skill in the Circle Skills plugin, listed in the Claude marketplace, recovers USDC from a legacy Circle CLI Gateway deposit made with the `--method eco` option. The description adds a condition: the deposit's fixed refund recipient is the SCA's backing EOA. It says to use recover-eco-funds for legacy Eco intents, including ones that are stuck or expired, so an expired intent like yours is among the situations it names.